**While setting up Claude Science I've hit two different errors: "Some plugins couldn't be added" and "A plugin can't currently be added here." Do they mean the same thing?**

They are separate messages, and each has its own fix when you're adding the plugins for Claude Science, the beta feature in Claude for paid plans.

For "Some plugins couldn't be added", visit claude.ai/science and look at which plugins are turned on. That shows you which ones made it through.

For "A plugin can't currently be added here", open Claude on your computer.